**Our API key isn't tied to a single workspace. How do I tell the Rust SDK which workspace to use, ideally once for the whole app?**

The Claude API Rust SDK (the `anthropic` crate, in beta) gives you two options when a key isn't scoped to one workspace. Per request, call `.workspace_id("wrkspc_...")` on each request's params. To set it once, build the client with a default header, where `id` holds the workspace ID:

```rust
let client = anthropic::ClientBuilder::from_env()
    .default_header("anthropic-workspace-id", id)
    .build()?;
```

One limit applies to the second option. The Admin API refuses the `anthropic-workspace-id` header, so make Admin API calls with a client that was built without it.